New code that works with files or skills through the Claude API can omit beta headers: the Files API and the Skills API are out of beta. The header requirement returns only for session-scoped file listing, where `files.list` is filtered by `scope_id` for a Claude Managed Agents (beta) session. That request needs `managed-agents-2026-04-01`, and the Anthropic SDK's `client.beta.files` does not add it, so the caller supplies it.